**Tracing a failed start on Managed Agents 0.20.0 to auth or telemetry**

A server that won't start after the move to self-hosted Claude Managed Agents 0.20.0 may be reacting to customized access control or telemetry. Other symptoms help separate the two. Rules permitting more than planned point to your own authorization service, whose rules and related settings need updating. An exported log or rejected MCP and model calls point to headers and telemetry, so review `inference.headers`, exported traces and `OTEL_LOGS_EXPORTER`.